**Q: Do I need a special plan or account to get Auto mode in the Code tab of Claude Desktop? I'm on the Anthropic API.**

No. Auto mode is available to all users on the Anthropic API. It is the permission mode in which Claude runs without routine permission prompts, while a background classifier checks actions such as most shell commands and network requests before they run. What it does require is a supported model: Claude Opus 4.6 or later, Sonnet 4.6 or later, Haiku 5.5, or a Fable model.

If your session already uses one of those models and Auto is still unavailable, your organization may have disabled it. Administrators can turn auto mode off with the `disableAutoMode` key in managed settings.